"Which API keys spend the most this month?" is answered by ranking an organization's Claude results by cost, and tokens or requests can serve as the ranking metric too. A dashboard or finance report needs the numbers bucketed by day, hour, or minute. Assigning spend means splitting it by model, workspace, service tier, API key, or requesting identity. All three jobs are handled by the Usage and Cost Analytics API, which is in beta.